At seven in the morning, a warehouse manager writes that nobody on his team can open the inventory system and that more sites are going dark. The on-call support lead needs to know how serious to call this and how fast to act.

In the priority framework of the ticket-triage skill in Anthropic's customer-support plugin, this is P1 (Critical), the highest of four levels. P1 covers a production system down, data loss or corruption, a security breach, or all or most users affected. Its indicators are that the customer cannot use the product at all, data is being lost, corrupted or exposed, a security incident is in progress, or the issue is worsening or expanding in scope.

The skill's SLA expectation, meaning its response-time target, is a response within 1 hour, continuous work until the issue is resolved or mitigated, and updates every 1-2 hours.